One twentieth of the base input price, or 5%, is what cached tokens cost to read on Claude Opus 5.5, Claude Opus 5.6, Claude Sonnet 5.5 and Claude Sonnet 5.6. The share drops to one fortieth, or 2.5%, on Claude Fable 5.1, Claude Fable 5.2, Claude Mythos 5.1 and Claude Mythos 5.2. Models outside those two groups charge one tenth, or 10%. This model-dependent rate is the cache read price in Claude's prompt caching.